**Q: Zoom webhooks or WebSockets: which one suits which job?**

The Zoom plugin guide "Retrieve Meeting Details and Subscribe to Events," in the `anthropics/knowledge-work-plugins` repository, says WebSockets are best for real-time dashboards and high-frequency events, and webhooks are best for standard backend processing. A WebSocket delivers events over a persistent connection, which the guide rates as lower in latency. A webhook delivers each event as a new HTTP request to your endpoint, with higher latency and simpler setup. A dashboard that shows participants joining and leaving in real time fits the WebSocket description, while a post-meeting workflow is among the uses that the guide lists for webhooks.